A genealogy site wants hundreds of scanned parish records read in parallel, but it has built just one agent. The developer is about to spend a week creating worker agents first.

That step is optional in Claude Managed Agents (beta). Dynamic workflows let an agent write a program that runs many agents in phases, and they need neither a roster (the list of agents it delegates to) nor an advisor. The workflow can define its own agents while `workflows.inline_agents` is enabled, which is the default. This Python block is enough:

```python
multiagent={"type": "multiagent_20261001", "workflows": {"type": "enabled"}}
```

A roster or an advisor can be added later, because workflows also work alongside them. The `system` prompt needs a line saying when to start a run, and the session needs a budget, since each agent in a run uses tokens. On Amazon Bedrock, `multiagent` takes only the `coordinator` type.